To record what actually blocks a launch at a given company, Anthropic's product-legal plugin lists each issue seen in past launch reviews alongside how often it came up, counsel's typical call and an example. The illustrative sample shows new data collection at 8/10 and third-party integration at 6/10, both rarely blocking; a comparative marketing claim at 3/10, "Substantiation required"; and children's data at 1/10, "Blocked pending full review." This four-column calibration table is named the key output of the `cold-start-interview` skill in the claude-for-legal repository.